Between 3 and 5 named presets belong in every playground, each of them snapping all the controls to a cohesive combination. Alongside the presets, sensible default values keep the page from opening empty or broken, so it looks good the first time it loads. Both rules come from the `playground` skill, which builds interactive HTML explorers and lives in Anthropic's claude-plugins-official repository.